`sandbox_egress_restricted` is an error code that the Claude API's beta Archive Federation Issuer endpoint, `POST /v1/organizations/federation_issuers/{federation_issuer_id}/archive`, can return. It comes with HTTP status 403, and the code is the value of `error.details.error_code` in the response body. The endpoint, which archives a registered external OIDC identity provider, can also return the general HTTP errors that any Claude API method can return.